**Q: Which analytics does /pre-meeting actually run after the portfolio is saved, and where does tracking error come from?**

Once the saved portfolio exists on the portfolio analytics platform, the /pre-meeting skill of Claude for Financial Advisors has Claude run the platform's allocation, risk and scenario reads along with its fund-health read. A further step follows. The allocation read returns a closest model, and Claude benchmarks the risk read to that model. That benchmarked call is what returns tracking error and the active contribution behind it. The skill describes the benchmark step as the thing that turns an allocation difference into its impact.